`meta-pixel-capi-check` checks a Meta pixel and Conversions API setup and is one of the skills in Meta Ads Skills by PaidSync.ai, a plugin on the Claude marketplace. It looks at whether each key event is received and compares browser counts against server counts. The check also covers deduplication keys, event match quality and Meta's own fixes.